An animal shelter's public adoption site is PHP, and the staff intake tool is Ruby. A part-time developer adding Claude-written pet bios through Google Cloud installed only the Anthropic library in each project and suspects that something for Google sign-in is missing.

For Claude Models on Google Cloud (Google managed), both languages pair the Anthropic SDK with a Google auth package. PHP pulls in the two with a single Composer command and uses the class `Anthropic\Vertex\Client`:

```bash
composer require anthropic-ai/sdk google/auth
```

Ruby adds them in two Bundler commands and uses `Anthropic::VertexClient`:

```bash
bundle add anthropic
bundle add googleauth
```

The auth package names differ slightly: `google/auth` for PHP and `googleauth` for Ruby. Each client uses Application Default Credentials, which might require running `gcloud auth application-default login`.